**Three lists, each inside the last: browser use models on AWS and Azure**

Claude's browser use tool lets Claude navigate, read, and interact with webpages in a browser that your application runs. It has the status Available through the Messages API on Amazon Bedrock (bedrock-runtime), Claude Platform on AWS, and Microsoft Foundry (hosted on Azure). The shared status hides a difference, because the three platforms support 13, 11, and 7 models respectively. The lists nest, so they can be learned from the smallest outward.

The innermost list belongs to Microsoft Foundry (hosted on Azure). Its seven models come from three families: Claude Opus 5.5, Claude Opus 5, and Claude Opus 4.8; Claude Sonnet 5.6, Claude Sonnet 5.5, and Claude Sonnet 5; and Claude Haiku 5.5. All seven also appear on both AWS platforms, which makes them the complete set that supports browser use on all three.

Four additions produce the Claude Platform on AWS list: Claude Opus 5.6, Claude Fable 5.2, Claude Fable 5.1, and Claude Fable 5. Seven plus four gives its 11 models.

Two more additions produce the Amazon Bedrock (bedrock-runtime) list: Claude Mythos 5.2 and Claude Mythos 5.1. Written out, its 13 models are Claude Fable 5.2, 5.1, and 5; Claude Mythos 5.2 and 5.1; Claude Opus 5.6, 5.5, 5, and 4.8; Claude Sonnet 5.6, 5.5, and 5; and Claude Haiku 5.5.

The parenthetical in each platform name matters. Amazon Bedrock without the bedrock-runtime label and Microsoft Foundry (hosted on Anthropic) have their own model lists for browser use, and the counts above do not describe them.